**Self-check: predict the result of a session override**

These questions cover Claude Managed Agents (beta) with the Python SDK. The call below creates a session from an existing agent and environment, using `agent_with_overrides` to change the agent's configuration for that session.

```python
override_session = client.beta.sessions.create(
    agent={
        "type": "agent_with_overrides",
        "id": agent.id,
        "model": {"id": "claude-sonnet-5-6"},
        "system": None,
    },
    environment_id=environment.id,
)
print(f"Model: {override_session.agent.model.id}")
print(f"System: {override_session.agent.system}")
```

1. What do the two `print` lines report?
2. Which tools and skills does the session have?
3. The agent sets its own `effort`. Which level does this session use?
4. What changes if `"model"` is also set to `None`?

**Answers**

1. They report the resolved values: the model is `claude-sonnet-5-6`, and the system prompt is cleared. Python's `None` is the `null` that clears a field, and `system`, like `skills`, can always be cleared.
2. It has those of the agent version being referenced. An omitted field is inherited, a field with a value is replaced in full, and a field set to `null` or an empty array is cleared. The call leaves out `tools`, `skills` and `mcp_servers`, so all three are inherited.
3. It uses the default effort level of `claude-sonnet-5-6`. The override replaced the entire `model` object, and the agent's `effort` went with it. Setting `effort` inside the override's `model` object selects a level, and an unsupported level gets a 400 error.
4. The request fails with a 400 `agent_model_required` error, since every session needs a model. `model` is one of three exceptions to clearing; `tools` and `mcp_servers` are the others, and those can be cleared only under certain conditions.